A hospital pharmacist is helping with a trial that repackages a tablet already on the market as a liquid. Since the medicine is already sold, he asks whether it really needs to be written up as the thing under test. Under the NIH/FDA protocol template in Anthropic's Clinical Trial Protocol skill for Claude Code, it does. Section 6, "Study Intervention," includes a product with a marketing authorization in three cases:

- when it is used or assembled (formulated or packaged) in a way different from the approved form
- when it is used for an unapproved indication
- when it is used to gain further information about an approved use

His liquid version falls under the first case because it is formulated differently from the approved form, so the protocol describes it as a study intervention under the Section 6 subheadings.